**Seat assignment for Claude invite link joins**

Seat assignment puts each person who joins a Claude organization through its invite link into the lowest available seat tier. What happens when no seats are available depends on how the plan was bought. Self-serve Team and Enterprise plans purchase a seat automatically and charge it to the organization. Sales-assisted plans and plans purchased through AWS Marketplace buy nothing, and the person's request waits for an admin to review it.